**You required a tool call and got `wait`**

A Claude API request forced Claude to use some tool, and the response called `wait` instead of one of your custom tools. This is valid behavior when the request declares the wait tool for async tools, since it is as much a member of `tools` as any other entry. Wherever forcing is permitted, two `tool_choice` settings can reach it: `tool`, which can name it explicitly, and `any`, which can pick it.